# What a Claude API user profile records about a customer

A user profile in the Claude API is a record of an entity that a platform serves, such as an end-user of its product or a company to which it resells Claude access. `POST /v1/user_profiles` creates one and returns a `UserProfile` object. Three parts of that object carry descriptive information that the platform supplied.

The first is `external_user_details`. These details are the platform's own statements, and Anthropic does not verify them. All seven fields always appear in the object, and each one reads `null` until the platform provides a value:

- `account_status` is the state of the entity's account on the platform: `active`, `suspended` or `blocked`.
- `country` is the country the platform associates with the entity, as an ISO 3166-1 alpha-2 code.
- `email_hash` and `name_hash` are hashes of the email address and the name, computed by the platform.
- `entity_type` is `individual`, `business`, `non_profit` or `government`.
- `onboarded_at` is when the entity opened its account with the platform, in RFC 3339 format (UTC).
- `reference_id` is the platform's own reference for the entity.

The object as a whole is absent under two legacy beta headers, `user-profiles-2026-03-24` and `user-profiles-2026-08-18`.

The second part is `name`, the real-world name of the company or individual. On a profile whose `access_type` is `passthrough`, meaning a company that the platform resells Claude access to, `name` holds that company's name. It stays `null` until the platform supplies one.

The third part is `metadata`, a map of arbitrary key-value pairs. It holds at most 16 pairs, with keys of up to 64 characters and values of up to 512 characters.